From first draft to working integration, a tool passes through three stages, each with two things to get right. While defining it, write a detailed description and choose a specific name. While running it, validate the inputs every time before execution, and answer failures gracefully with informative error messages that let Claude adapt. While reviewing the whole, keep the number of tools limited, because too many can confuse the model, and test the interactions across various scenarios. Together these are the six recommended practices for effective tool use with the Claude API.